Mei runs a Python data-cleaning agent on autoscaled workers and wrote `MyRedisStore` so one worker can continue another worker's session. Her tests so far are a few asserts she thought of herself, and she suspects they miss edge cases.

Her class is a `SessionStore` adapter for the Claude Agent SDK, and the Python SDK includes a conformance suite that checks such adapters and runs under pytest. She installs pytest:

```bash
pip install pytest
```

Then she writes an async test marked `@pytest.mark.anyio`:

```python
import pytest
from claude_agent_sdk.testing import run_session_store_conformance


@pytest.mark.anyio
async def test_my_store_conformance():
    await run_session_store_conformance(MyRedisStore)
```

The argument to `run_session_store_conformance` is a factory that takes no arguments. The suite invokes it one time for each contract it checks, so every contract gets a newly built store. Handing over the class directly works here because `MyRedisStore` has a constructor with no arguments, and each store it builds must start empty.